Ben, a security-minded reviewer, is tempted to tell an author on the Anthropic SDK for Java that their code trusts the server's reply without verifying it.

REVIEW.md in anthropics/anthropic-sdk-java tells him to hold back. Reviewers don't report a missing runtime check of an API response, a missing runtime type check of input the caller's types cover, or missing client-side validation, and they don't suggest one as an idiom or for robustness. There are two exceptions: a value that decides a security or permission question, and reading into an error body that may not be an object, where that read would otherwise throw, though the fields it reads still pass through as-is. Ben raises the point only if one of those applies. He also leaves out what an application can do to its own process, credentials or telemetry.